Dozens of private workflows that no one can see, audit or improve tend to appear when people adopt AI tools with no oversight, a situation called shadow AI. An organization avoiding it gains consistent setups across teams, security controls that apply from the very first user, and one location for distributing updates after a workflow gets better. The practice that delivers this, according to Anthropic's guide "Deploying Claude across your organization," is provisioning Claude Cowork plugins at the admin level.